`initial_events`, the kickoff events in a Claude Managed Agents scheduled deployment, are replayed verbatim on every run. The kickoff text must therefore use relative dates, such as "today" or "the last N days as of this run", and never a literal date. The launch-your-agent skill's API reference says to re-read the text for hard-coded dates before sending the request that creates the deployment.